**Can my script check whether Claude Tag read-only mode is on?**

*I'd like our deploy job to read the read-only flag, and maybe toggle it off for a moment when needed. Which Claude Tag API endpoint handles that?*

There isn't one. The Claude Tag API, in beta for Claude Enterprise organizations, has no endpoint that reports read-only mode or changes it. Checking the mode or turning it off is a task for an organization owner in claude.ai, on the **Advanced** tab of Claude Tag's **Slack** page, where it appears as **API / Terraform read-only mode**. Your deploy job doesn't need it off for API calls anyway: the mode limits manual changes by people, and endpoints respond identically in either state.